**Which field do I set so the hillclimb report marks a score as not really different from baseline?**

Set `significant` to `false` on the `SplitScore`. In the hillclimb state schema (v2), that optional boolean states whether the score is significant compared with the baseline variant. When it is `false`, `report.html` greys the score out and attaches a "within noise" badge:

```json
{"score": 0.74, "ci_lo": 0.66, "ci_hi": 0.82, "n": 120, "significant": false}
```

The same rule helps when reading a report. Any greyed-out score carrying the "within noise" badge comes from a `SplitScore` with `significant: false`, meaning the result is not significant against the baseline, even if the number itself is higher.